Three messages reach Noor, a support trainee, within minutes. One says the app crashes on saving, one asks where a setting is, and one begins by wishing for something the product lacks. She is unsure how to tell them apart on paper.

The taxonomy in the ticket-triage skill, part of Anthropic's customer-support plugin in anthropics/knowledge-work-plugins, defines three categories that fit, each with signal words, the terms that hint at a category.

**Bug** means the product is behaving incorrectly or unexpectedly. Signals include error, broken, crash and not working.

**How-to** means the customer needs guidance on using the product. Signals include "how do I", "where is" and configure.

**Feature request** means the customer wants a capability that doesn't exist. Signals include "would be great if", "wish I could" and "any plans to".

Noor's crash report is a Bug, the question about the setting is a How-to, and the wish is a Feature request.